**I just picked up a new client who has only had two invoices from me, and one is overdue. I assume invoice-chase in the Small Business plugin treats new clients as good payers until they prove otherwise?**

No. The invoice-chase skill in Anthropic's Small Business plugin needs a minimum of 3 invoices before it will score a customer's payment behavior. With fewer than 3, the customer defaults to `occasionally-late`, the middle of its three scores, not `good-payer`. Your two-invoice client would therefore get the Neutral tone that goes with that score: a professional, factual follow-up with no judgment. For customers who do meet the minimum, the score comes from their QuickBooks payment history for the last 12 months.